Finding out which environment variables Anthropic's `ant` command-line tool recognizes got easier on 2026-12-07, when release 2.17.0 put them in the man page and in `--help`. Narrowing a workspace listing by user profile became possible in that release through the filter `user_profile_ids`. List output changed too: the items come out as a single YAML list when the command is given `--format yaml`.